**Our logs show an `exhausted` error that landed a moment after we posted a `user.message`. Which kind of stop is that, and is the timing normal?**

The timing is possible. In a Claude Managed Agents (beta) session with async tools, where the agent makes tool calls through scripts, an `exhausted` error is a `session.error` event whose `retry_status` has the type `exhausted`. The kind that originates outside a model request can come while the server starts to run any thread again, including right after your message or answer.

It is also the only kind of stop at which your next message ends scripts on the primary thread. That message rule doesn't apply when the error arrives as the thread starts to run again.